**An API key won't dispatch Claude Code cloud sessions from CI**

A CI job that holds only an API key of the form `sk-ant-xxxxx` can't create a session in a Claude Code self-hosted environment (public beta, Team and Enterprise plans), and it can't send that session a follow-up either. The credential these calls need is an OAuth token from a claude.ai account, obtained by running `claude auth login`. The rule covers both dispatch commands: `claude -p ... --environment`, which creates the session, and `claude -p ... --cloud`, which sends the next turn.